A workout planner on Claude Haiku 5.5 reacts to an "injury reported" button with two additions to the chat, placed right after Claude's last ordinary reply: one changes the effort level, and the next tells Claude to avoid knee exercises. The effort change alone always went through at that spot. The pair returns a 400 error.

Both additions are mid-conversation system messages, meaning `role: "system"` entries in the Messages API `messages` array. Consecutive `system` messages are judged together. If any one of them carries content, the placement rules for content-carrying messages apply to the whole group, so the empty effort-only message does not count as a valid predecessor for the text.

The group must directly follow a `user` turn or an `assistant` turn ending in a server tool result, and must precede an `assistant` turn or end the array. The planner moves both messages after the member's next `user` message.